Hana teaches biology and wants to lay out how thirty topics in her course depend on one another. Typing those connections as paragraphs produces a tangle that she can't check. She asks Claude Code for a visual tool to explore the topic instead.

Her request fits the playground skill from the playground plugin in Anthropic's claude-plugins-official repository. The skill is meant for cases when a user asks for an interactive playground, explorer or visual tool for a topic. It applies especially when the input space is large, visual or structural and hard to express as plain text. Hana's web of topics is both large and structural. The skill produces a playground, a single HTML file with controls, a live preview and a prompt that she can copy back into Claude once she has explored the options.